Rosa runs a neighborhood bakery and wants to ask regulars which new breads they would buy. She keeps her forms in Jotform and already works with Claude, so she wonders whether she can handle the questionnaire from Claude.

The Claude marketplace lists a plugin for this called Survey Builder, made by Jotform Inc. Its listing says users can create, edit and share Jotform surveys, manage response collection and explore permitted replies. For Rosa, that spans writing the bread questionnaire, revising it, getting it to customers, controlling collection and then reading the replies she is permitted to see. To start, she uses the "Add to Claude" link on the Survey Builder listing and connects her Jotform account.